`ANTHROPIC_CUSTOM_HEADERS`, `default_headers`, `extra_headers` and `with_options(default_headers=...)` all feed custom HTTP headers into a request, and the `anthropic` Python SDK 1.x merges them without regard to letter case. Names such as `X-Team` and `x-team` count as one header. That comparison applies in two operations: a later entry replacing an earlier entry of the same name, and `omit`, which removes a header, finding its target.